If a Claude API request that carries a JSON schema is slower than usual, check whether the schema is new, was edited, or has gone unused for more than a day. The API converts each schema into rules restricting what the model may write, and that conversion adds time. It keeps the resulting rules in a cache until 24 hours have passed since they were last used. An unchanged schema in regular use avoids repeating the delay. This caching behavior belongs to structured outputs, configured through `output_config.format`.